**When I give Claude Code a claude.ai artifact link, it pulls it in with WebFetch like any other URL, doesn't it?**

Not when the Artifact tool is available. Claude Code 2.1.277 improved artifact link handling so that Claude reads claude.ai artifact links with the Artifact tool instead of WebFetch. The condition matters: the switch applies only in sessions where the Artifact tool is available. The change is also specific to claude.ai artifact links, so it is a rule about that one kind of link and the tool Claude picks to read it.